`anthropic-workspace-id: wrkspc_...` cannot be attached to every request that a Claude API client makes. A client whose API key is scoped to the whole organization sends the header, with a workspace ID as its value, on its Claude API requests, such as calls to `https://api.anthropic.com/v1/messages`. The same client has to omit it on Admin API requests, because the Admin API refuses it. Code that builds headers for such a key should add this line to Messages calls and skip it for Admin API calls:

```bash
-H "anthropic-workspace-id: wrkspc_..."
```